Claude Cowork and chat began merging into one Claude on September 16, 2026, according to Anthropic's announcement of that date. Cowork had been a separate place that Anthropic built for bigger work. In the merged Claude app, a user can bring a quick question or hand over something larger, such as a report due at noon, in the same place. Anthropic said Claude takes the task from there and carries on even after the user has closed their laptop.